The office manager of a family construction business keeps signed contracts partly in email, partly on a laptop and partly in a filing cabinet, and she is unsure what to answer when a setup conversation asks where they are stored. The cold-start-interview skill of the commercial-legal plugin, found in Anthropic's claude-for-legal GitHub repository, tells Claude to record the location according to its type. For a CLM, a contract lifecycle management system, Claude notes the system name and what the "executed/signed" status is called there. For Drive or SharePoint, it notes the exact folder path or shared link. When storage is scattered or has no single location, as hers is, Claude records "manual upload", and the agent then prompts the attorney each time it runs.